`/process-letter` is a command in the Investment Banking plugin, which lives in Anthropic's GitHub repository anthropics/financial-services. Its job is to draft a process letter or bid instructions. The command file, `plugins/vertical-plugins/investment-banking/commands/process-letter.md`, describes it in its front matter and then directs Claude to load the `process-letter` skill and draft process correspondence:

```markdown
---
description: Draft a process letter or bid instructions
argument-hint: "[IOI or final bid]"
---

Load the `process-letter` skill and draft process correspondence.
```